**Servers that a legacy MCP client can use**

A legacy Model Context Protocol (MCP) client, on revision `2025-11-25` or earlier, establishes a session with an `initialize` handshake. It works with a dual-era server, which supports both legacy and modern (`2026-07-28` and later) versions. That server answers `initialize` and serves the client according to the negotiated legacy revision. The client also works with a legacy server, following the legacy revision. The versioning rules of `2026-07-28` treat that legacy-to-legacy case as out of scope.